Leaving the desk doesn't mean losing track of a task Claude is running. The user can check its progress, reply when Claude has a question, or change direction from a phone, and can kick off a new task there that continues in the cloud. All of this happens in Claude Mobile under the new Claude experience, where chat and Claude Cowork are one. If the task depends on the computer's files or apps, Claude Desktop must remain open on that computer.